`/plugin-dev:create-plugin`, the guided creation command in the plugin-dev toolkit, sorts a Claude Code plugin's requirements into five component types. Skills carry specialized knowledge or user-initiated actions such as deploy, configure and analyze. Agents handle autonomous tasks like validation, generation and analysis. Hooks provide event-driven automation, for example validation and notifications. MCP (Model Context Protocol) covers integration with external services such as databases and APIs. Settings hold user configuration in `.local.md` files.